**Which Microsoft 365 actions does Claude check with me about, and can I get it to stop? I'm on Pro with my work account.**

By default, in chat and Cowork and outside "Automatically approve" mode, Claude asks you to confirm each time the Microsoft 365 connector on a work or school account is about to:

- send or forward an email
- send a Teams message
- create, change, delete, or respond to a calendar event
- set an automatic reply

Because you're on Pro, you can turn the prompts off. On Free, Pro, Max, and Ultra plans, choosing Always allow for any of these tools lets Claude use that tool without asking each time. Team and Enterprise plans follow different rules, where the option depends on admin settings and on when the organization first added the connector.